**None of our Claude Tag bundles list `code.claude.com`, yet a session behind our self-hosted Agent Proxy fetched a page from it. Is that a bug?**

No. Depending on your organization and the kind of session, Claude Code's self-hosted Agent Proxy (beta) lets sessions reach some Anthropic hosts by default, with no bundle allowing them. It forwards those requests without adding a credential. The default includes:

* `*.frame.claudeusercontent.com`, the Artifact host, which also serves pages published by people outside your organization
* `code.claude.com`, the Claude Code documentation
* `claude.com/docs`, `claude.com/blog`, and `claude.com/resources/articles`, for `GET` and `HEAD` requests over HTTPS

To close one off, add it to a bundle as a blocked domain or write a request hook.